A print-on-demand shop's artwork-checking agents seem to fetch new proxy tokens far too often. On inspection, the OAuth server always replies with a lifetime of five minutes, while the expiry written inside each token is an hour away. The proxy honors the hour.

A self-hosted Claude Managed Agents server with `inference.credentials.supplier: oauth_exchange` and a token exchange decides lifetime by `inference.credentials.exchange.expiry` (`CMA_INFERENCE__CREDENTIALS__EXCHANGE__EXPIRY`). The default, `expires_in`, takes the earlier of two things: the response's `expires_in` and the token's `exp` claim. Here the five-minute figure comes first, so it wins.

The other value, `jwt_exp`, reads the `exp` claim alone and disregards the response's `expires_in`:

```yaml
inference:
  credentials:
    exchange:
      expiry: jwt_exp
```

The server then treats each token as valid until its `exp` claim. It still stops using a cached token `inference.credentials.renew_before` (default `90s`) ahead of expiry.